**Test Plan: A Python Helper That Adds System Context in Claude Managed Agents**

The helper under test wraps the beta call in the Python SDK that sends a `system.message`, the Claude Managed Agents event for appending system-level context mid-session.

```python
def add_system_context(client, session, lines):
    client.beta.sessions.events.send(
        session.id,
        events=[{
            "type": "system.message",
            "content": [{"type": "text", "text": line} for line in lines],
        }],
    )
```

**Case 1: a single runtime detail.** Call it with `["The user's current timezone is America/New_York."]` on an agent whose primary model is Claude Sonnet 5.5, with no tool events pending. Expected: accepted.

**Case 2: size limits.** Each string becomes one text item, and `content` accepts 1 to 1000 items. Lists of 1 and of 1000 strings are in range. An empty list and a list of 1001 strings are not, so the helper's caller should catch them first.

**Case 3: unsupported model.** Repeat case 1 with Claude Sonnet 5 as the primary model. Expected: rejection with the validation error `model_does_not_support_mid_conversation_system`, which signals that the primary model does not support the event.

**Case 4: blocked session.** Bring the session to idle with `stop_reason: requires_action`, where it waits on a `user.custom_tool_result` or `user.tool_confirmation` from the application. Expected: rejection, because the helper sends `system.message` by itself. Adding a `user.message` to the request would not help, except with async tools, where a `system.message` can follow a `user.message` in one request.

**Gap found.** Case 4 calls for a second code path that places the `system.message` after a tool result event in the same request, or that waits until the pending tool events are resolved.